**Is a rollback still possible after the cluster upgrade?**

Not to release 0.16.0 or earlier of self-hosted Claude Managed Agents. A rollback that far back depends on a cluster running version 1.35 of Google Kubernetes Engine (GKE), and a cluster can't be taken back to 1.35 once it has moved on. Settle whether you might need such a release before the first step of the move to Agent Sandbox `v1beta1`, since that step upgrades an older cluster to 1.36.3-gke.1767000 or a later 1.36 version.